Five additional points of uptime, millions of dollars removed from inventory, a new shingle developed in half the time, and a planned plant that no longer needs to be built are the results one roofing CEO cites as evidence that AI is paying off. Three software tools have also been retired because Claude took over their work. The CEO is David Humphreys of TAMKO Building Products, answering Anthropic's question about how he knows the investment is working.